**Review Checklist for a Finished Sales/BD Tear Sheet**

This checklist applies to the Sales/Business Development template in the tear-sheet skill of the S&P Global plugin, found in the anthropics/financial-services repository. The template produces a briefing that prepares a sales or BD team for a client meeting. Each check below reflects an instruction the template gives Claude.

**Balance of the page**
- Company Overview and Strategic Priorities together occupy roughly 40-50% of the page.
- The Financial Snapshot, the simplified table of scale and direction, is small and clean and has only secondary prominence.

**Key Relationships entries**
- No name stands alone. Each carries a parenthetical descriptor, following patterns such as "Bloomberg — competitor (financial data terminal)" or "AWS — vendor (primary cloud infrastructure)".
- A rep reading any entry can tell what the relationship means, not just which company is involved.

**Recent News & Developments**
- There are between three and five bullets, each a single sentence.
- The most recent item is at the top, and dates appear wherever they were available.
- The latest earnings report comes first, since the template ranks it as the most important recent event for a sales meeting and the frame for the rest.
- M&A, product launches, leadership changes and major wins follow it.

**Conversation Starters**
- The suggested questions carry a clear label stating that they are Claude's synthesis. They are not raw data from the tools, and the label says so.

The plugin's README also states that generated outputs and data are not guaranteed to be correct and should always be verified.